**Q: I haven't opened it yet, but Zoom's official React sample for the Meeting SDK is built around hooks, isn't it?**

It is not. The `zoom-meeting-sdk-web` skill in the partner-built Zoom plugin (anthropics/knowledge-work-plugins repository) says zoom/meetingsdk-react-sample uses imperative initialization rather than React hooks. The sample calls `ZoomMtg.preLoadWasm()` and `ZoomMtg.prepareWebSDK()` at module level, outside the component. It POSTs `meetingNumber` and `role` to an auth endpoint to get a signature. It then sets the `zmmtg-root` element's display to block and calls `ZoomMtg.join` inside the `success` callback of `ZoomMtg.init`:

```tsx
document.getElementById('zmmtg-root')!.style.display = 'block';

ZoomMtg.init({
  leaveUrl: window.location.origin,
  patchJsMedia: true,
  leaveOnPageUnload: true,
  success: () => {
    ZoomMtg.join({
      signature,
      meetingNumber,
      userName,
      passWord,
      success: (res) => console.log('Joined:', res),
      error: (err) => console.error('Join error:', err),
    });
  },
  error: (err) => console.error('Init error:', err),
});
```